**Who signs off on a breaking change to MCP**

A breaking change or major revision to the Model Context Protocol (MCP) specification gets its final approval from the same people who vote on Specification Enhancement Proposals (SEPs) and approve new Maintainers. They also vote on governance matters, where their participation is expected, and they have administrative rights across every MCP GitHub repository. `MAINTAINERS.md` lists them under their role, which SEP-2148, the MCP Contributor Ladder (Final, dated 2026-01-15), names Core Maintainer.